Long-running agentic coding or knowledge work on Claude Opus 5.6 can get a plan or course correction mid-generation from a second model, provided that model is one of nine. Six come from the Mythos and Fable lines (`claude-mythos-5-2`, `claude-fable-5-2`, `claude-mythos-5-1`, `claude-fable-5-1`, `claude-mythos-5`, `claude-fable-5`) and three are Opus models (`claude-opus-5-6`, `claude-opus-5-5`, `claude-opus-5`). Here Opus 5.6 is the executor and the second model is the advisor, configured through the advisor tool, which is in beta on the Claude Messages API. Other advisor choices fail with a `400 invalid_request_error`.